**I figured every Mythos version gets browser automation on bedrock-runtime, so I was planning on Claude Mythos 5. Is that fine?**

That assumption misses one gap. For the browser use tool (`browser_toolset_20260801`, which lets Claude work webpages in a browser your application runs), Amazon Bedrock (bedrock-runtime) lists Claude Mythos 5.2 and Claude Mythos 5.1 through the Messages API, but Claude Mythos 5 is absent from its list.

If you are staying on bedrock-runtime and want a Mythos model, pick 5.2 or 5.1. If Claude Mythos 5 itself is the requirement, it does appear in the browser use lists for other platforms, including the Claude API and the separate platform called Amazon Bedrock.